Priya runs IT for a logistics company and keeps a spreadsheet of reusable skills that team leads fill in by hand each month. She wants real numbers instead. The Claude API's Get Skill Usage endpoint provides them for organizations on a Claude Enterprise plan, called with an API key that has the `read:analytics` scope:

```http
GET /v1/organizations/analytics/skills?date=2026-03-10
```

The response holds `data`, an array of `AnalyticsSkillActivity` objects. Each row carries adoption counts (`distinct_user_count`, `invocation_count`, `enable_count`) and money fields (`attributed_list_price`, `estimated_overage_spend`, `currency`). Each row also has four per-product objects: `chat_metrics` for claude.ai, `claude_code_metrics`, `cowork_metrics`, and `office_metrics` for Office Agent. Priya can map these fields to spreadsheet columns, allowing for nulls in several of them. Data typically arrives with a 1-day lag and goes back no earlier than 2026-01-01.